**A conversation about Claude fast mode and Microsoft Foundry**

Two engineers were planning to use fast mode, the premium-priced setting that produces output tokens more quickly from the same Claude model.

**Priya:** On the Claude API I add `speed: "fast"` to each Messages API request. For an agent in Managed Agents, I put the same setting on the agent's model object. Which pattern does Microsoft Foundry follow?

**Tomas:** Neither. On Foundry the deployment decides the speed. Fast mode has separate model IDs ending in `-fast`, such as `claude-fable-5-2-fast` for Claude Fable 5.2. You send the request to a deployment of that model and leave `speed` out.

**Priya:** Does that hold for only one of the hosting options?

**Tomas:** It holds for both, hosted on Azure and hosted on Anthropic. What differs is the model list, and the two lists have nothing in common. Hosted on Azure has Claude Opus 5.5 and nothing else. Hosted on Anthropic has Claude Fable 5.2 and Claude Mythos 5.2. Both go through the Messages API.

**Priya:** We want Claude Mythos 5.2, so the Azure-hosted option is out.

**Tomas:** Yes. For Claude Mythos 5.2 or Claude Fable 5.2 on Foundry, pick hosted on Anthropic. Outside Foundry, the Messages API has both models in fast mode on the Claude API and on Claude Models on Google Cloud, in its Anthropic managed and Google managed forms. In those places you go back to setting `speed: "fast"` on the request.

**Priya:** Could we later wrap Claude Mythos 5.2 in a fast agent through Managed Agents?

**Tomas:** That combination isn't listed on any platform, for Claude Mythos 5.2 or for Claude Fable 5.2. Their fast mode is listed for the Messages API only.